Two conditions together make a Claude request fail with status 400: the organization is HIPAA-enabled, and the request includes the beta header `thinking-display-titles-2026-12-01`. The cause is an eligibility gap. That header belongs to thinking titles, brief status lines displayed during Claude's reasoning, and titles lack HIPAA eligibility. The broader thinking feature, in which Claude works through a problem ahead of its reply, remains eligible, so the header is the thing such an organization has to leave out.